**Too shallow or too sprawling? Two symptoms, two controls**

When a Claude Opus 5.6 agent reasons too lightly about individual steps, the issue is depth, which the effort parameter governs. When it does more total work across the agentic loop than wanted, the issue is breadth, which `task_budget` governs (a Messages API beta requiring `task-budgets-2026-03-13`). Both can be set together. One link between them deserves attention: reasoning is not free under a budget, because thinking tokens reduce the countdown, and adaptive thinking shrinks as fewer tokens remain.